**How can I mark a `String` as a date in a Java class for Claude structured outputs? The Jackson annotations I've found only add descriptions or hide fields.**

Type-specific constraints come from Swagger Core (OpenAPI 3), whose `@Schema` and `@ArraySchema` annotations the Claude Java SDK also reads. They live in `io.swagger.v3.oas.annotations.media`.

```java
import io.swagger.v3.oas.annotations.media.ArraySchema;
import io.swagger.v3.oas.annotations.media.Schema;

static class Concert {

    @Schema(format = "date")
    public String performedOn;

    @ArraySchema(minItems = 1)
    public List<String> performers;
}
```

`performedOn` gets the `date` format, and `performers` needs one entry or more. Mixing the two annotation families is allowed, but if a Jackson annotation and a Swagger annotation set the same schema field, Jackson's takes precedence. Local validation checks constraint keywords only, so an unsupported `format` value might fail later at the API.